The `fallback` block in a Claude Messages API response marks where one model handed a refused request over to the next under server-side fallback, a beta feature. When the conversation continues, that block stays in the assistant turn that the app sends back. Later requests also keep the beta and the `fallbacks` field, as this Python SDK example shows:

```python
client = anthropic.Anthropic()
messages = [{"role": "user", "content": "How do I prevent buffer overflows in C?"}]

first = client.beta.messages.create(
    model="claude-opus-5-6",
    max_tokens=1024,
    fallbacks="default",
    messages=messages,
    betas=["server-side-fallback-2026-07-01"],
)

messages.append({"role": "assistant", "content": first.content})
messages.append({"role": "user", "content": "Show me an example."})

second = client.beta.messages.create(
    model="claude-opus-5-6",
    max_tokens=1024,
    fallbacks="default",
    messages=messages,
    betas=["server-side-fallback-2026-07-01"],
)
```